**Q: Going through per-item results, I found a few tasks where our obviously weaker model beats the stronger one. My gut says those tasks are buggy. Is that a reasonable read?**

It matches the guidance in the eval-audit-and-sweep audit checklist from Anthropic's "Picking the Right Model" workshop. The checklist calls these inverted items: individual items where a clearly weaker system outscores a clearly stronger one. It says they far more often reveal a task or grader bug than a genuine capability inversion, and gives an ambiguous label, an over-rigid match and a leaked hint as examples. When results are available, it has Claude look for inverted items as a smoke test and treat them as a good starting point for close inspection.